Priya maintains a remote weather server that speaks the Model Context Protocol (MCP). She publishes a small JSON file describing it and keeps that file open in a second browser tab while she tests.

The file is a Server Card, a static JSON document that describes a remote MCP server before any protocol exchange. Since version 2.21.0, the MCP Inspector web client shows it beside the live connection. Priya connects over Streamable HTTP or SSE, opens **Connection Info**, whose sections all collapse, and finds the **Server Card** section. **Run hosting checks** and **Refresh** sit at its top.

The Inspector looks for the card in two places. If Priya imported the server from a card, it uses the source saved at import. Failing that, it tries the reserved location `<server URL>/server-card`.